**Middleware that tags every call**

An archaeology field-notes assistant has an HTTP layer that attaches the conversation's server-side reference to all outgoing Claude API calls. Chat works, but the pre-send length check now fails with a 400.

The reference is the `thread` parameter of message threads, a Messages API beta (header `message-threads-2026-08-12`) that lets later turns send only new messages. The length check uses token counting, which threads don't support: a token counting request containing `thread` gets a 400 error. Exempt that call from the middleware. Build its body from the app's own copy of the full conversation, and include `system` and `tools`, even though continue requests on the thread omit them. With an SDK thread helper, the full conversation is available as `thread.messages` in Python or `thread.Messages()` in Go.